Priya runs a small bakery and drafts her weekly supplier emails with Claude on her iPhone. A friend who uses the same app shows her something on his screen that she cannot find anywhere on hers. She restarts the phone and checks again, but her app looks the same as before.

When Claude for iOS is not showing the latest features, the mobile app may need a manual update through the App Store. Priya opens the App Store, taps the "My Account" button or her photo at the top of the screen, scrolls down to the pending updates, and taps "Update" next to Claude for iOS. One exception applies: Claude for Intune is the managed version of Claude for iOS for Enterprise plans, and if an organization installed it through Intune, the IT team controls when it updates.